**Way to confirm every investor in a Juniper Square fund got their K-1?**

Use `document-coverage-audit`, a skill in the Juniper Square plugin for Claude. It goes investor by investor and checks whether everyone in a Juniper Square fund received a given document for a tax year or a quarter. The K-1 is one of four document types that the plugin's marketplace listing names; the others are the 1042-S, the NAV (net asset value) statement and the account statement. The listing also says that the skill flags what a quick search misses, in addition to running the per-investor check.